Solving a school's timetable takes about six minutes, and the developer of the scheduling assistant worries about keeping a network connection alive that long while `claude-opus-5-6` has nothing to do.

No connection is needed with async tools on the Claude Messages API. The app answers the solver call with `status: "running"`, and Claude may then call the declared `wait` tool. The app can hold that call, which means leaving it unanswered for a while. The response has already returned, so nothing stays open.

Holding fits when a call is running and `wait` is the only call in the response. The hold lasts until the first of three events: a running call has a result to send, the user sends a message, or the time limit passes. That limit is the smaller of Claude's `timeout_seconds` and the tool's `max_wait_seconds`. The app then answers `wait` with a `tool_result` in the next `user` message.